**Q: I thought the offline build of Claude Desktop for Linux never went online for its components. So why does one device show a download error? Is that a separate problem from a corrupted file?**

It can be the same problem. When a file in the offline package is damaged and `disableAutoUpdates` isn't set, Claude Desktop first tries to fetch a replacement from `downloads.claude.ai`. On a network that blocks that host, the attempt fails, and you see a download error in place of a message about damaged files.

The repair is identical in both cases. Reinstall the `.deb` of the version that's installed, then restart the app:

```bash
sudo apt install --reinstall ./claude-desktop-offline.deb
```

On a device that gets the package from your own apt repository, run `sudo apt-get install --reinstall claude-desktop` instead.